Two controls accompany computationally designed binders into the laboratory: the natural partner of the target as a positive control, and, as the specificity control, the binding-dead mutant named in the dossier for each lead. The expression and assay team also gets the panel of surviving designs, the report, the dossier, the models and the controls. Binder Gauntlet, the design guide in the anthropics/life-sciences repository, sets out this handover and holds that no result carries meaning before the assay returns a yes-or-no answer on binding.